Noor's agent asks before running its tools, but that stricter setting is not written anywhere in her Terraform files. She is preparing an upgrade and wants the agent to keep asking.

After upgrading to Anthropic Terraform provider 0.2.0 (2026-12-15), an `anthropic_beta_agent` plans one update if a permission policy differs from the default where the configuration writes none, either in a `default_config` or on a tool listed in `configs`. For `agent_toolset_20260401` the default is `always_allow`, so that update loosens the policy, and the plan needs to be read.

To keep the policy, Noor does one of two things before upgrading. She can write it in the configuration, which in 0.2.0's object form is:

```hcl
permission_policy = { always_ask = {} }
```

Or she can list the `default_config` or `configs` that holds the policy in `ignore_changes`.